**My Claude API prompt cache stopped hitting and I can't see why. How do I find what changed?**

Log the full JSON body of several consecutive requests, then diff each adjacent pair. Prompt caching is a prefix match, so one changed byte invalidates everything after it. In a growing conversation the two payloads are supposed to differ at the end, where the newest turn was appended. The overlap has to be byte-identical: the earlier request's prompt should reappear unchanged as the beginning of the later one. Remove the `cache_control` markers first, since the moving marker always differs. Then read the diff from the top. The first divergence inside the overlapping region is the point where the cache was invalidated.